`CLAUDE_ENV_FILE` in Claude Code names a shell script whose contents run before each Bash command in the same shell process. Besides being something you write yourself, it is also populated dynamically by hooks. Four hook events do this: SessionStart, Setup, CwdChanged, and FileChanged. Because the file runs ahead of each Bash command, exports that end up in it are visible to those commands.